Can a running Claude Managed Agents (beta) session be capped after the fact? It cannot: a session created with no budget stays without one. The decision about how much the session may spend has to be made up front and sent with the call that creates it. In the Anthropic Rust SDK, that means calling `.budget(...)` on `SessionCreateParams`, with the amount in cents (`"1000"` is $10.00):

```rust
let cap = BetaMonetaryAmount::builder().amount("1000").currency(BetaCurrency::Usd).build();
let params = SessionCreateParams::builder()
    .agent(&agent_id)
    .environment_id(&environment_id)
    .build()
    .budget(BetaManagedAgentsBudget::limit(cap));
```